`ant beta:sessions:events send --session-id "$SID"` sends events to a Claude Managed Agents session (beta) from Anthropic's `ant` CLI. The command accepts its request body as YAML on stdin, for example through a `<<'YAML'` heredoc. The body is an `events:` list. For a user message, the item has `type: user.message` and a `content:` list holding a block with `type: text` and the `text` itself.

```sh
ant beta:sessions:events send --session-id "$SID" > /dev/null <<'YAML'
events:
  - type: user.message
    content:
      - type: text
        text: Summarize the repo README
YAML
```